Comparing what people said across dozens of meetings at once, while also drawing on a user's calendar, the web and connected apps such as Slack, Gmail and Notion, is work that Claude can delegate. The Fireflies listing in the Claude marketplace attributes these abilities to Fred, the AI assistant from Fireflies that arrives with its connector.